**We run a Claude Enterprise MCP tunnel on both Helm and Docker Compose. How do I read a setup failure on each?**

On both, the setup component logs `init failed` with the cause. If a status such as 401 follows `registering certificate`, look up the fix for that status. Helm installs show the log with this command (replace `mcp-tunnel` if your install has another name):

```bash
kubectl -n mcp-tunnel logs job/mcp-tunnel-setup
```

Docker Compose logs keep the Helm chart's names, so translate them. `tunnel.id` means `TUNNEL_ID` in `.env`, `tunnel.domain` means `TUNNEL_DOMAIN` in `.env`, and each key of the `mcp-tunnel` Secret is a file in `data/`. After correcting the cause, run setup again unless that error's fix gives another step.